**What the review-reputation skill reads**

Anthropic's Small Business plugin, published in the GitHub repository anthropics/knowledge-work-plugins, includes a skill named review-reputation. Its inputs fall into three tiers: required, optional and always available.

The required tier is a single backbone connection, and any one tool from three categories satisfies it. A CRM (HubSpot, Monday.com, Salesforce or Zoho CRM) contributes tickets and feedback. A payments connector (PayPal, Square or Stripe) contributes disputes and refunds. A storefront (Shopify or Square) contributes order history, meaning who bought what and when, along with fulfillment and refund patterns. Square appears in two of the categories. Shopify orders, fulfillment times and refunds are read as behavior rather than opinion, a topic covered in the skill's `churn-signals.md` file. Although the backbone is labeled required, the skill's `sources.md` reference also states that the skill "works on day one with nothing connected at all."

Two connections make up the optional tier. A support desk, Zoho Desk, provides complaints in the customer's own words, and Gmail provides complaint and praise language found in threads.

The last tier is always available. Web research reaches publicly visible reviews on Google, Yelp and Facebook. Pasted or exported reviews are also accepted, and the skill calls them "the best source there is."

For public reviews, an export is the preferred form. According to the skill, Google Business Profile and Yelp both let the owner download their reviews, and the export holds the rating, date, reviewer name and full text, including reviews that the public page paginates away. Claude is told to ask for an export the first time the skill runs.